Ines, a platform administrator, deploys several containerized agents written with the Claude Agent SDK. She wants all of them reporting to the company collector, but she would rather not ask each team to edit and re-review its code.

Configuring OpenTelemetry through the process environment fits, and it is the recommended approach for production deployments. The SDK runs the Claude Code CLI as a child process, which inherits the application's environment by default. Variables set before the application starts, whether in a shell profile, Dockerfile, Kubernetes manifest, or orchestrator, are picked up by every `query()` call with no code change, and `options.env` can be omitted entirely.

```bash
export CLAUDE_CODE_ENABLE_TELEMETRY=1
export OTEL_METRICS_EXPORTER=otlp
export OTEL_LOGS_EXPORTER=otlp
export OTEL_EXPORTER_OTLP_PROTOCOL=http/protobuf
export OTEL_EXPORTER_OTLP_ENDPOINT=https://collector.example.com:4318
```

TypeScript code that does pass `options.env` replaces the inherited environment, so it must include `...process.env`.